While debugging, Oliver pasted a database password into `notes.txt` in his project folder. He had already added the deny rule `Read(./notes.txt)` in Claude Code, so he assumes the file can't end up in his pull request.

That assumption is wrong for Claude Code's `/ship` command, which can commit all uncommitted changes, new files included, before opening the pull request. A deny rule such as `Read(./notes.txt)` doesn't keep a file out of that commit. `/ship` also checks only file names, such as `.env`, so a password inside an ordinary-looking file goes unnoticed.

Before typing `/ship`, Oliver looks inside his files for secrets and sets this one aside:

```bash
git stash push -u -- notes.txt
```

Once the watch ends, meaning Claude's ongoing checking and fixing of the pull request, `git stash pop` restores the file.